**Do I have to send the `ce-plugins-2026-09-01` beta header to list Plugin installation settings? I thought it was mandatory.**

It is optional. List Plugin Installation Settings, part of the Plugins API for Claude Enterprise organizations, accepts `anthropic-beta: ce-plugins-2026-09-01` but does not require it. If you leave the beta header out, the request must send the `anthropic-version` header. This request omits the beta header and includes the version header:

```bash
curl https://api.anthropic.com/v1/organizations/plugins/$PLUGIN_ID/installation_settings \
    -H 'anthropic-version: 2026-10-21' \
    -H "Authorization: Bearer $ANTHROPIC_API_KEY"
```

Existing code that already sends the beta header can keep sending it. Before removing the header from such code, confirm that `anthropic-version` is present.